**Interview question: "What is wrong with this cached Claude API request?"**

The candidate is shown TypeScript SDK code that uses top-level `cache_control`, which caches the last cacheable block of the request automatically.

```typescript
const response = await client.messages.create({
  model: "claude-opus-5-6",
  max_tokens: 16000,
  cache_control: { type: "ephemeral" },
  system: `Sent at ${Date.now()}. You are an expert on this large document...`,
  messages: [{ role: "user", content: "Summarize the key points" }],
});
```

*Part 1: find the defect.* A good answer points at `Date.now()`. The prompt cache matches on the request prefix, and the timestamp changes the system prompt on each call, so the cache is invalidated silently. A strong candidate adds the related causes unprompted: a UUID in the system prompt, key ordering that is not deterministic, and a set of tools that changes between calls.

*Part 2: prove it from the response.* The evidence is `response.usage.cache_read_input_tokens`, the count of tokens served from the cache. If it stays at zero over repeated requests that were meant to share a prefix, something is altering that prefix.

*Part 3: explain the cost.* Tokens written to the cache appear in `response.usage.cache_creation_input_tokens` and are billed at about 1.25x the uncached rate. A write that is never read is therefore more expensive than sending the tokens uncached.

*Part 4: name the trap in `input_tokens`.* `response.usage.input_tokens` counts uncached tokens only, at full cost. Cached reads are reported in their own field at a lower price. A candidate who quotes one discount for every Claude model is mistaken, because the read price differs by model.